**Q: Sentence-by-sentence TTS or WebSocket for a Claude and ElevenLabs voice assistant?**

Choose the ElevenLabs WebSocket API. The Claude Cookbook notebook "Low latency voice assistant with ElevenLabs" presents it as giving the lowest latency with the best audio quality. Two properties account for this. The WebSocket API maintains context across the text chunks that stream in from Claude, which gives natural prosody (rhythm, stress and intonation). It also returns audio chunks as soon as they are ready.

Sentence-by-sentence text-to-speech (TTS), where each completed sentence goes out in its own call, also achieves excellent latency. Its weakness is quality: the TTS model lacks context about what follows, so the speech sounds disconnected between sentences. The WebSocket approach minimizes latency while keeping the audio natural.